`terraform apply` for a Claude Enterprise Frontier Safeguards (EFS) Amazon S3 bucket takes three variables and runs after `terraform init`. In bash or zsh:

```bash
terraform init
AWS_REGION=us-east-1 terraform apply -var "bucket_name=<bucket name>" \
  -var "organization_id=<organization id>" -var "region=us-east-1"
```

For `organization_id`, copy the Anthropic organization ID exactly; the AWS Organizations ID is a different value. PowerShell needs three adjustments: run `$env:AWS_REGION = "us-east-1"` first with your own region, leave `AWS_REGION=...` off each terraform command, and turn every backslash into a backtick.